A GitHub Actions workflow can't read a private Claude Code plugin marketplace in another repository with its default token, whose access stops at the workflow's own repository. Use a personal access token or an app token with read access to the marketplace repository. The general CI/CD rule is to configure a git credential helper before installing plugins from private repositories. On GitHub Actions, that means exporting the token as `GH_TOKEN` and then running:

```bash
gh auth setup-git
```